"Model Context Protocol: Advanced Topics" is a Claude Academy course about the Model Context Protocol (MCP). It consists of 11 lessons, arranged in three sections. "Core MCP features" comes first, "Transports and communication" follows it, and "Assessment and next steps" closes the course. The opening section deals with sampling, notifications and roots, while the middle one turns to JSON message types and to two transports, STDIO and StreamableHTTP.